**A conversation during onboarding to Enterprise Frontier Safeguards**

A new engineer joined a team whose Claude Platform workspace uses Enterprise Frontier Safeguards (EFS), the beta program in which Anthropic doesn't retain prompts and responses and safety data goes to a customer-owned bucket. She brought her questions to the platform lead.

*"Something still inspects our requests, right?"*

"Yes. Anthropic runs automated safety monitoring, meaning systems that look for patterns of misuse across many requests. No person sees our content during that step."

*"And afterward, could someone at Anthropic look at what it flags?"*

"That would be Anthropic Human Review, which is always off under EFS. Our sandbox workspace is different: it sits on Anthropic-managed storage with Anthropic Human Review on, so a small, specialized Anthropic team can review that workspace's monitoring findings."

*"I wrote a misuse classifier at my last job. Can I plug it in?"*

"EFS has no place for customer classifiers. The checking is done by Anthropic's automated safety monitoring."

*"Is there a log of Anthropic staff touching our data?"*

"Access Transparency records access by Anthropic personnel, for whatever falls within its coverage. Don't go searching it for entries about our bucket, though. On Claude Platform it keeps no record for data in customer-owned storage."

*"What do we ourselves do in the bucket?"*

"Ours receives Safety Cases, which people on our side review, so we're allowed to write our response files there. That's the single permitted change. We add nothing else and leave every other object untouched. If the bucket didn't receive Safety Cases, we wouldn't write to it at all."